**An invoice-forwarding rule that never fires**

After adding Claude-written tasting notes to a craft brewery's ordering app, the developer created a mail rule to forward Anthropic's invoices to accounts payable. Weeks of traffic later, the rule has caught nothing.

The app uses Claude Models on Google Cloud (Anthropic managed), which is the Claude API run by Anthropic and reached through a Google Cloud project. This offering bills through Google Cloud Marketplace, and Anthropic doesn't send a separate invoice. Anthropic meters the usage and reports it to Google Cloud in Claude Consumption Units, each worth $0.01 USD. By that rate, 48,250 units equal $482.50. The charges appear on the brewery's Google Cloud bill.

The developer can delete the rule and point accounts payable to that bill. To look at usage and cost data, open the **Usage** and **Cost** pages in the Claude Console.